**Environments and sessions in Claude Managed Agents**

Two objects in the Claude Managed Agents (CMA) API determine where and how an agent runs. The description below follows the API reference in Anthropic's launch-your-agent repository, a Claude Code skill that guides founders through building on CMA.

An *environment* holds networking and package configuration. It is reusable and, unlike an agent, it is not versioned. It is created with `POST /v1/environments` and a body like this one:

```json
{"name": "<name>-env",
 "config": {"type": "cloud", "networking": {"type": "unrestricted"},
            "packages": {"pip": ["pandas"], "npm": []}}}
```

Six package managers are supported: apt, cargo, gem, go, npm and pip. Packages are cached across sessions. Each environment name must be unique within its workspace, and deleting an environment works only when no session references it.

Networking can also be restricted with the `limited` type:

```json
{"type":"limited","allowed_hosts":["api.example.com","*.example.com"],"allow_mcp_servers":true,"allow_package_managers":true}
```

Both booleans are false unless set, and the entries in `allowed_hosts` are bare hostnames with no scheme. An environment that declares `packages` under limited networking must set `"allow_package_managers":true`; otherwise the create request fails with a 400.

A *session* is a single run. Its sandbox is provisioned when the session is created, but work begins only with the first event. `POST /v1/sessions` takes `agent`, `environment_id` and `title`, along with optional `vault_ids` and `resources`, where a resource is a `memory_store`, a `file` or a `github_repository`. Giving `agent` as a plain ID string selects the agent's latest version. The object form `{"type":"agent","id":"...","version":1}` pins one version instead.